**How client-side fallback continues on the model that replied**

A tutoring app sends a student's question to Claude Sonnet 5.5, gets a refusal, and client-side fallback obtains an answer from Claude Sonnet 5. The student then asks for more detail. Claude Platform's rule is that this follow-up stays with the model that answered, here Claude Sonnet 5. Client-side fallback needs some means of honoring that rule across turns, and the means it uses is its fallback state. A developer looking for "sticky routing" here has the wrong term, since that name applies to server-side fallback.